Kwame runs infrastructure for a logistics startup and built an agent on the Claude API to edit configuration files on request. Twice now, an edit has wiped out settings a colleague added the week before, because the agent wrote its change without looking at what was already there.

The pattern Kwame needs is called reading before writing, a form of environment inspection applied to file operations. Before Claude modifies any file, it needs to read and understand that file's current contents. The rule may seem obvious, but it is one to follow always when building agents that touch files. Kwame should provide a tool that lets Claude read files as well as change them, and instruct Claude to read each file's contents before making any modification, so that every edit starts from what the file holds now.